Two values live inside `max_list_cost`, the field of a Claude Managed Agents (beta) session budget that sets the spending cap. `amount` is a string of whole US cents, so `"500"` means $5. `currency` currently accepts only `USD`.

```json
{"amount": "500", "currency": "USD"}
```

Java and PHP spell the field `maxListCost`, while C# and Go use `MaxListCost`. In C# and Go the inner values are capitalized too, as `Amount` and `Currency`.